A validation script for an insurer's transcript archive fails whenever a tool call points to a file and no matching text follows. It processes remote session transcripts from the Compliance API for Claude Enterprise organizations. In some organizations, Claude can send connector text through a file: the `tool_use` input holds a `sha256:<hash>:<path>` reference, and the tool result normally ends with an entry holding the text.

The script's rule is too strict, because that entry can be missing. Examples include a call that was denied, a user who stopped Claude while it was running, text that was edited before it was sent, and a session that ran on a self-hosted runner pool. File uploads and attachments use the same kind of reference and get no entry at all. The script should record an unmatched reference and continue instead of rejecting the transcript.